**Q: I came across something called Grasp in the Claude marketplace. What is it for?**

Grasp is a plugin listed in the Claude marketplace, and it is aimed at deal work. Its listing describes it as "Deal-work workflows powered by Grasp company lookup, table creation, import, buyer, transaction, table enrichment, contact, and market research tools." The plugin therefore supplies workflows, and those workflows draw on eight kinds of Grasp tools: looking up companies, creating tables, importing, working with buyers, working with transactions, enriching tables, finding contacts and researching markets. The subjects that its skills mention include targets, acquirers, investors and M&A transactions. The listing page has an "Add to Claude" link.